The Sales and Supply Chain pages are two of the four command-center pages in the Claude for Manufacturing plugin. Chain 1 feeds the Sales page at quote release, and the page carries commercial performance for the period, with the intake record and the quote attached to the run. The Supply Chain page is fed by the sourcing half of Chain 5 and carries the supplier signal and the sourcing package.